**Q: When replaying an old incident with the On-Call Kit, what information goes in, and does it hit our real systems?**

The replay protocol in Anthropic's On-Call Kit (`eval/replay.md`) blinds the input first. For each holdout, a resolved incident the playbooks were not mined from, you take only what was knowable at detection time: the triggering alert or the first message. The discussion thread and the resolution are left out. The run is then live. You invoke the `triage` skill read-only against real connections, a skill being a markdown instruction file that tells Claude how to do one job. The diagnosis is produced exactly as it would have been posted.